**Why `"europe-west1"` works for Claude Sonnet 4.6-era models but not Claude Sonnet 5.6**

Naming one specific region, such as `"europe-west1"` or `"us-east5"`, restricts requests to that region on Claude Models on Google Cloud (Google managed). It also restricts the choice of model to Claude Sonnet 4.6 and earlier. A newer model like Claude Sonnet 5.6 needs the global endpoint (`"global"`) or a multi-region one (`"us"` or `"eu"`). The single-region type is the regional endpoint, hosted at `{region}-aiplatform.googleapis.com` and meant for strict compliance mandates or single-region data residency.